**The default time limit on marketplace clones**

By default, 120 seconds is how long Claude Code waits on the git clone of a plugin marketplace (the catalog that plugins are installed from). The limit holds both for the first clone, when you add the marketplace, and for a re-clone made to update it. A clone that needs longer fails, and Claude Code suggests setting `CLAUDE_CODE_PLUGIN_GIT_TIMEOUT_MS`. The error text to look for is `Git clone timed out after 120s`.